**Q: I record my sales calls. What does the crm-autopilot skill pull out of a transcript?**

The crm-autopilot skill in Anthropic's small-business plugin calls the call transcript its highest-value input, and it has Claude extract seven fields:

- **Next step:** what was agreed and by when, usually said in the last two minutes.
- **Owner of the next step:** whether it falls to the business owner or the customer.
- **Budget signal:** any number mentioned, even in passing.
- **Timeline:** dates, seasons, or phrases like "before the end of the quarter".
- **Objection:** what the customer pushed back on.
- **Other people:** anyone named who wasn't on the call.
- **Competitor mentioned:** who else the customer is talking to.

The skill's reasoning is that a recording holds everything the owner would otherwise type from memory, badly, three days later.